**My understanding is that an admin has to switch something on before I can connect Campaign Monitor to Claude. Is that so, and where is the setting?**

That's right, and connecting takes two steps. First, an administrator enables the connection under Settings > API & Integrations. Then you sign in, and you do that on Campaign Monitor's own sign-in page. Once Campaign Monitor is connected to Claude, you can check campaign performance, look into your audience and draft campaigns in plain language, within what you can already see in Campaign Monitor. If you aren't an administrator yourself, the first step needs someone who is.